Serving a widget's HTML from a TypeScript MCP server takes a call with five arguments: the server, a name, the URI, an empty object `{}` and a callback. The data-returning tool is registered separately, with `description`, `annotations`, `inputSchema` and `_meta: { ui: { resourceUri } }` followed by a handler. In Anthropic's `build-mcp-app` skill these calls are `registerAppResource` and `registerAppTool`, imported with `RESOURCE_MIME_TYPE` from `@modelcontextprotocol/ext-apps/server`, while `McpServer` is imported from `@modelcontextprotocol/sdk/server/mcp.js`.

```typescript
registerAppResource(
  server,
  "Contact Picker",
  "ui://widgets/contact-picker.html",
  {},
  async () => ({
    contents: [{
      uri: "ui://widgets/contact-picker.html",
      mimeType: RESOURCE_MIME_TYPE,
      text: pickerHtml,  // your HTML string
    }],
  }),
);
```